The RSVPify connector for Claude has a family of tools whose names start with `bulk_`. Its Claude marketplace listing includes these six:

```
bulk_group_guests
bulk_tag_guests
bulk_ungroup_guests
bulk_untag_guests
bulk_update_import_contacts
bulk_update_plus_one_allowance
```

The grouping and tagging tools each have a counterpart named for the reverse action, while the two `bulk_update_` tools refer to import contacts and to the plus-one allowance.